**How many ways are there to authenticate to Claude Platform? I'm drafting an onboarding note for new engineers and want the list right.**

Your note needs three entries. Claude Platform offers these kinds of credentials:

1. API keys
2. Interactive OAuth login
3. Workload Identity Federation, abbreviated WIF

Each option has its own cases for use, so the note should present them as a choice that depends on the situation. For engineers who need more depth, the Claude Platform WIF reference defines the precedence order among credentials, the schema of the profile configuration file, and the layout of the configuration directory.